`/v1/organizations/rbac_groups/{rbac_group_id}/members` is the Admin API path for the membership of a group in a Claude Enterprise (claude.ai) organization. A `GET` request reads the group's members, and a `POST` request adds to them. Removal uses a longer path that includes the person's user ID: `DELETE /v1/organizations/rbac_groups/{rbac_group_id}/members/{user_id}`.